`claude-plugins-official` is one of the official marketplace names, which Claude Code reserves for Anthropic's plugin marketplaces. If you put one of these exact names in the top-level `name` of your own `marketplace.json`, `claude plugin validate` still passes. The failure comes later, when you add the marketplace. Claude Code refuses it with a message that starts:

```text
The name '<name>' is reserved for official Anthropic marketplaces
```